**`auth_required` after login in the MCP Inspector**

`auth_required`, when the MCP Inspector prints it after a successful login, means the Model Context Protocol (MCP) server refused the new token. The message is identical for a `401` and a `403`, so it doesn't reveal which status the server returned. Send the token yourself to see the status, replacing `<token>` with its value:

```bash
curl -i -X POST http://localhost:3000/mcp -H "Content-Type: application/json" -H "Authorization: Bearer <token>"
```